**Q: What does "north star" mean for a human-agent team, and can the agent come up with it for us?**

In Claude Academy's course on building effective human-agent teams, a north star is an ambitious goal that is also measurable. Both qualities are part of the definition, so an inspiring slogan that nobody can measure doesn't qualify. Setting it is a human job: people choose the north star, and agents help work towards it. Once the team has agreed on the goal, write it down and pin it somewhere the agent can read it. A goal that lives only in people's heads can't guide the agent, because for an agent anything that isn't written and accessible doesn't exist.